**Commercial products and consumer products at Anthropic**

"Commercial products" and "consumer products" are two categories that Anthropic uses for its offerings. Claude for Work and the Claude API are examples of commercial products. Claude Free and Claude Pro are examples of consumer products. The named products are illustrations of each category and not necessarily complete lists. Anthropic applies the distinction when explaining its Data Processing Addendum (DPA), where the explanation concerns the commercial category.